A detail saved about one person must not be applied to a different recipient when the shopping agent in Anthropic's commerce-agents repository helps a customer buy for someone else. Age, interests and budget may come only from the request, the supplied profile, or a recall result concerning that same recipient. If all three leave the recipient unidentified, the agent has two choices: ask a single question, or present varied options while stating that the person's tastes are not known. The `search-discovery` skill lays down these rules.